Reviewers at a construction firm ask for a page that lists only the claude.ai chats inside one project and lets them step back to earlier results. The developer's current request covers the whole company.

An organization-wide query to the Compliance API chat list, meaning one without `user_ids[]`, offers neither feature. Backward pagination with `before_id` is not supported there, and the `project_ids[]` filter is not available. Both work only in the user-filtered form, which takes 1–10 user IDs from List organization users and always sorts by `created_at`:

```bash
curl --fail-with-body -sS -G \
  "https://api.anthropic.com/v1/compliance/apps/chats" \
  -H "x-api-key: $ANTHROPIC_COMPLIANCE_ACCESS_KEY" \
  -H "anthropic-version: 2026-10-21" \
  --data-urlencode "user_ids[]=user_01WxYzAbCdEfGhJkMnPqRsTu" \
  --data-urlencode "project_ids[]=$PROJECT_ID"
```

Alternatively, each listed chat includes `project_id`, so the firm's code can match on that field after a forward organization-wide walk. The endpoint is for Claude Enterprise organizations only.